Will switching off uploads and bulk jobs also silence the live assistant? The developer of a warehouse forklift-training Q&A tool asks this before changing permissions on Claude Platform on AWS.

It will not. The lockdown policy intended for workspaces with Zero Data Retention (ZDR) data, which must not persist server-side, denies two IAM actions: `aws-external-anthropic:CreateBatchInference` and `aws-external-anthropic:CreateFile`. Synchronous inference, meaning `POST /v1/messages`, is authorized by a different action, `CreateInference`, and the Deny leaves it available.

Available does not mean granted. A Deny-only policy gives a principal no permissions at all, so a role holding nothing else cannot call a model. The role needs a separate Allow policy that includes `CreateInference`, for example the managed `AnthropicInferenceAccess`. The Deny itself blocks creation only; other file and batch actions stay undenied unless they are listed.